The `/mnt/session/outputs` directory belongs to Anthropic's cloud sandboxes for Claude Managed Agents (beta), where the session's system prompt instructs the agent to copy its final deliverables into it. Self-hosted sandboxes have neither the directory nor that instruction in the system prompt. A finished file therefore remains at the path where the agent wrote it, usually somewhere under the working directory. The self-hosted worker does not upload it.